**Prerequisites for a repository that a cloud thread adds to itself**

In Claude Code Projects, which are in public beta on Pro, Max, Ultra, Team, and Enterprise plans, a cloud thread can add a repository to itself when its task needs one the project doesn't have. Such a repository has the same two prerequisites as a repository added to the project. The Claude GitHub App must be installed on it, and your GitHub account must have push access to it.